**I've used Airtable for years, mostly as a standalone database. Before I look at the Claude plugin, does Airtable connect to the other tools we already run, like Jira and Salesforce?**

According to the Airtable plugin's listing in the Claude plugin marketplace, it does. The listing says Airtable offers sync integrations to Jira, Salesforce, Zendesk, Google Drive and Databricks, then adds "and the rest of your stack," so those five are named examples and the list is not presented as closed. It also says all of this is "backed by enterprise governance." These are the listing's claims about Airtable itself, given as part of its description of Airtable as the database and operations layer for agents.